**The relink procedure when `offline_access` was approved**

The relink procedure for a Linked billing connection with a refresh token (Claude Platform OAuth, beta) begins with scheduling. Billing through the connection stops from the unlink until your new code exchange succeeds, so agree on a time with someone who has the Admin or Billing role in the customer's organization. Then:

1. Unlink the customer if the profile reads **Linked**.
2. Request approval with the existing user profile and the same scope, including `offline_access`.
3. Replace the stored `connection_id` and OAuth tokens with the new ones.

The profile returns to **Linked**.